The `operation` field on a memory version names the kind of change that produced it. Memory versions are the immutable snapshots that Claude Managed Agents memory stores (public beta) record for each mutation of a stored text file. The field has three values. It reads `"created"` after `memories.create` at a new path, `"modified"` after a `memories.update` that changes `content`, `path`, or both, and `"deleted"` after `memories.delete`. In the Python SDK:

```python
for v in client.beta.memory_stores.memory_versions.list(store.id, memory_id=mem.id):
    print(v.operation)
```